Claude.ai's removal of the path-aware discovery fallback, effective January 8, 2026, affects a specific group of Model Context Protocol (MCP) servers. A draft announcement in Anthropic's anthropics/claude-ai-mcp repository identifies them as servers that relied on path-aware authorization server metadata discovery instead of implementing Protected Resource Metadata (PRM). The URL pattern such servers depended on is:

```
/.well-known/oauth-authorization-server/{path}
```